`"permission_error"` read from a Claude API SDK error's type accessor means the HTTP response was a 403, and `"billing_error"` means it was a 402. The first says the action is not allowed for this credential; the second reports a billing or payment problem. Neither is retryable. The accessor is `.type` in Python, TypeScript, Ruby and PHP, `.errorType()` in Java and `.Type()` in Go.